Sam is tidying up Claude Code on a work laptop and finds a plugin marketplace, a source of plugins, that was added months ago. One of its plugins took an afternoon to configure. Sam wants to know what is lost if the marketplace goes.

Removing a marketplace deletes its plugins' settings and saved data. Claude Code 2.1.327 improved `/plugin` so that the question asked before removing a marketplace says so.

Sam opens the command, chooses to remove the marketplace, and reads the question before answering:

```
/plugin
```

If that afternoon's configuration still matters, this question is the point at which to decline the removal and keep the marketplace.